A platform engineer named Tomás is filling in GitHub's form for a new app that will let Claude comment on issues and change code in his team's repository. The form lists many permissions, and he wants to know the smallest set that works. For a manually created custom GitHub App, the Claude Code Action setup guide lists three minimum repository permissions:

- Contents: Read & Write
- Issues: Read & Write
- Pull requests: Read & Write

No account permissions are required, so Tomás leaves that group empty. He sets "Where can this GitHub App be installed?" to his own preference, since the guide leaves that choice open, and then creates the app.